An OAuth profile is what `ant auth login` leaves behind in the Anthropic CLI: the command opens a browser, exchanges for a short-lived token and saves the profile, so there is no static key to manage. On a remote host without a browser, add a flag that prints the authorize URL and accepts the code back in the terminal:

```sh
ant auth login --no-browser
```

This interactive login is meant for development on your own machine. CI, servers and containers use Workload Identity Federation instead.